**The financial services plugin set for Cowork**

Cowork is a mode of the Claude Desktop app, and plugins add specialized capabilities to it. Anthropic publishes an open-source group of plugins aimed at finance work, with coverage for financial modeling, equity research, investment banking, and private equity. The same plugins also work in Claude Code.

All of them are kept in one public GitHub repository, `https://github.com/anthropics/financial-services`. Cowork can treat that repository as a marketplace, meaning a collection from which plugins are browsed and installed.

The repository is arranged as one core and several add-ons. The core is the financial analysis plugin. The add-ons are investment banking, equity research, and private equity, and each of them builds on the core.

Financial analysis has two jobs. As a modeling tool, it produces comparable company analyses, discounted cash flow (DCF) models, leveraged buyout (LBO) models, and 3-statement financials. As a foundation, it carries all the shared MCP (Model Context Protocol) connectors, which link Claude to financial data providers. The second job explains why the order of installation matters: the other plugins use the core's shared tools and data connectors, so financial analysis should be installed before them.

A third category sits beside the core and the add-ons. LSEG and S&P Global have built partner plugins that ship in the same repository, and these bring each company's financial data and analytics directly into Cowork.

AI-generated financial analysis from any of these plugins should always be reviewed by a qualified professional before it is used in decision-making.